A developer of a spreadsheet-analysis agent on Claude Opus 5.5 is puzzled. A test sent a conversation back with no changes, yet the response reported a dropped thinking block.

The test was the `--self-test` of `drop_block_probe.py`, the probe for preserved thinking, under which the Claude API matches each `thinking` block against the conversation that came before it. With the `thinking-binding-controls-2026-08-01` beta, the honest, unedited replay should return `input_transformations: []`.

A drop on that replay means something in the request path is already editing the history. Candidates are a proxy, an SDK middleware or a serializer. The developer should stop measuring and treat this as the first finding. Both replay responses, the honest one and the edited one, go into the report.